Fatima has a first draft of a pattern consistency audit from Claude Cowork, listing the filters across her ticketing app and naming one to reuse. Her manager asks what happens to the other filters, and Fatima isn't sure the pick suits the narrow page she is designing.

Two additions improve the draft. The first is a line in the prompt that asks for a consolidation plan:

```
if I should reuse one, list which other surfaces should migrate to it too
```

With that line, the audit becomes a design-system roadmap item, which answers her manager. The second is a screenshot of the destination, the page where the pattern is going. Once Fatima drops that screenshot in, Claude weighs fit and not just precedent when it recommends a pattern.